**Callback binding in the Unreal Join/Start Pattern**

The Unreal Join/Start Pattern, part of the Meeting SDK skill in the partner-built Zoom plugin of anthropics/knowledge-work-plugins, ends its four-step sequence with event callbacks: "Bind wrapper event callbacks before user-interactive meeting controls." Event callbacks are the handlers for events raised by the wrapper, the layer connecting Unreal code to the Zoom Meeting SDK. The pattern's ordering rule is that these handlers are attached first and the controls a user operates come after.